The `CMA_SANDBOX_WORKSPACE_KEEP` variable applies to Docker Compose deployments of self-hosted Claude Managed Agents, where it reduces how long each session's `/workspace` is kept. A workspace usually stays for 7 idle days, and deployments upgrading from 0.16.0 or earlier must leave disk space for that. To shorten the period, add a value such as `3d` to `.env`:

```
CMA_SANDBOX_WORKSPACE_KEEP=3d
```